# One endpoint, three hosts: List Workspace Rate Limits

The beta List Workspace Rate Limits endpoint of the Claude API is a GET request to `/v1/organizations/workspaces/{workspace_id}/rate_limits`. By default it returns only the rate-limit groups and limiter types for which the workspace has an override, meaning a workspace-level value stored in place of the organization's value. The endpoint is reachable at `api.anthropic.com`, on Claude Platform on AWS, and on Google Cloud (Anthropic managed). The path stays the same on all three, while the base URL and the authentication method belong to the platform.

At `api.anthropic.com`, the path follows the hostname directly, and the request carries `Authorization: Bearer $ANTHROPIC_API_KEY`.

Claude Platform on AWS also places the path right after the hostname, but that hostname contains the AWS region:

```
https://aws-external-anthropic.$AWS_REGION.api.aws/v1/organizations/workspaces/$WORKSPACE_ID/rate_limits
```

Requests to this host are signed with AWS SigV4, the AWS request-signing scheme, using AWS credentials.

Google Cloud (Anthropic managed) uses the hostname `claude.googleapis.com` and inserts a prefix before the standard path. The prefix names the Google Cloud project, the location `global`, and `claudeOrganization/invoke`:

```
https://claude.googleapis.com/v1/projects/$ANTHROPIC_GOOGLE_CLOUD_PROJECT/locations/global/claudeOrganization/invoke/v1/organizations/workspaces/$WORKSPACE_ID/rate_limits
```

As a result, `/v1` appears twice in the Google Cloud URL, once at the start of the prefix and once at the start of the endpoint path. Authentication there is a bearer token from gcloud.

One header is common to the reference curl requests for all three platforms. Each sends `anthropic-version: 2026-10-21`, an optional header on this endpoint, so that line needs no change when a request moves from one host to another.